Whenever an application sends a request to Claude through Microsoft Foundry, Anthropic learns which Azure tenant, which Azure subscription, and which Foundry resource that request was directed to. The information comes from Microsoft, and it arrives with each call, not just once. These three values are among the account identifiers for your Azure account that Anthropic gets on Foundry calls.